Claude Science, in its current form, is a part of Claude that adds tools for scientific research to a user's chats. It works in Claude on web, desktop, and mobile. It is not a separate program: that description belongs to the old Claude Science desktop app, which has closed.